A research librarian is writing a guide for faculty and wants to record exactly which browsing functions an AI connector for international health survey data offers. The Demographic and Health Surveys (DHS) MCP on the Claude marketplace, which lets AI tools query the DHS Program's public aggregate-indicator API, provides 14 tools. Nine of them are listing tools, recognizable by their shared prefix:

```
list_dhs_countries
list_dhs_surveys
list_dhs_indicators
list_dhs_tags
list_dhs_survey_characteristics
list_dhs_datasets
list_dhs_publications
list_dhs_geometry
list_dhs_data_updates
```

The names refer to countries, surveys, indicators, tags, survey characteristics, datasets, publications, geometry, and data updates. The librarian can enter these nine as one group in the guide and note that the remaining five of the 14 tools have names that begin with `search_`, `get_`, or `resolve_` instead.